Before approving a new tool, Priya, an internal reviewer at a mortgage company, asks two questions. Could an administrator do more by talking to an AI assistant than they are already allowed to do? And would the changes leave a record?

The Claude marketplace listing for nCino Mortgage Admin MCP, a plugin for managing nCino Mortgage users and org structure from Claude, addresses both in one sentence: "Every action runs against your existing permissions and is written to the audit trail." By the listing's account, the permissions that apply are the ones the user already holds, so an administrator acting through Claude works under the same rights as before. The claim about logging covers every action, so onboarding a loan officer or moving a team member to another branch would each appear in the audit trail.